Claude's Support team can help cancel a subscription when you have lost access to the account's email address and can't log in. Contact Support from an email address that you can access, and cc the email address in question. In the message, confirm that you want to cancel the subscription associated with the copied address, so that the team can assist.